A Claude Enterprise organization permanently registers its Google Cloud KMS key by pasting the full resource name into **Key resource name** and clicking **Add**, after checking the key against the displayed **Organization label**. Earlier, the dialog collects a **Display name**, the **Google Cloud KMS** selection and a checkbox acknowledging the documentation for customer-managed encryption keys (CMEK), followed by **Continue**. It starts at **Add key** under **Encryption keys**, on claude.ai's **Data and privacy** page within **Organization settings**.